**After a restart, my MCP client resubscribed and got `truncated: true`. What does that mean, and what should I be doing around restarts in general?**

In MCP Events (the Beta extension `io.modelcontextprotocol/events`), a server sets `truncated: true` when it can't serve from the cursor you sent. Treat the flag as a possible gap in what you received. If missing events would matter to your agent, re-read the authoritative state with tools instead of relying on the event history.

As for restarts, store the latest cursor (the server's opaque position in the stream) for each subscription durably, updating it after each delivery. When the client comes back up, it resumes each subscription from its stored cursor.